A property management firm's analyst is building two reports about faxes in Zoom Phone. One should cover the history for the whole company, and the other should cover only the leasing desk's line. She wonders whether both come from the same call.

They come from two different operations in the Zoom Phone API:

```
GET /phone/fax/logs
GET /phone/extension/{extensionId}/fax/logs
```

The first returns an account's fax logs, and its operation ID is `GetAccount'sFaxLogs`. The second returns the fax logs of one extension, identified by `extensionId`, and its operation ID is `Getuser'sfaxlogs`. Both IDs contain an apostrophe, and the second says "user" although its summary reads "Get extension's fax logs". The Phone reference in the partner-built Zoom plugin (anthropics/knowledge-work-plugins) lists both under the Fax tag, with the base URL `https://api.zoom.us/v2`.